`file_text` is the content that the `create` command of the Claude API's text editor tool (`text_editor_20250728`) writes to `path`. Despite its name, `create` is not limited to new files: when something already exists at that location, it is overwritten. The handler, which is the developer's code that executes the command, therefore checks for an existing file and makes a backup of it before writing. The `path` also has to be confirmed as inside the project root, since it is untrusted model output.